`../design-space-explore/reference/adapt-prior-model.md` is the reference that the `rfq-to-quote` skill in Anthropic's Claude for Manufacturing plugin loads for step 7, path B. Path B builds the estimating model from a prior part's model. The procedure has four parts: open the prior model, apply the changes, save the result as new, and never overwrite the original. If a user asks to update the prior model in place, the skill tells Claude to decline in one line.